Claude adapts easily when the categories in a support ticket classifier change. It handles revised class definitions and entirely new classes without extensive relabeling of training data. A traditional machine learning approach behaves differently: once it has been established, changing it is laborious and data-intensive. Categories that are likely to evolve over time are therefore a sign that Claude suits the ticket routing task.